When a teacher already holds a lesson and wants to get ready to teach it, Claude for Teachers includes a prep partner for that purpose. The teacher and the skill go through the key student task together, and what remains afterward is a short, teacher-only prep note. This agent skill is called `k12-lesson-prep` in the GitHub repository anthropics/k12-teacher-skills.